A landscaping company owner is about to let Claude help sort applications for a crew lead, and she wants to know what could go wrong before she starts. Anthropic's small-business plugin, in the anthropics/knowledge-work-plugins GitHub repository, includes a hiring-screener skill, and its reference file `gotchas.md` answers that question. The file lists failure modes "that produce an unfair shortlist, an indefensible one, or a candidate experience that costs the owner their reputation."

Each entry explains why the failure matters and shows bad handling, with good handling set against it. The entries include screening without a rubric, scoring something the rubric does not name, the prestige proxy, rejecting for a missing fact, the invented rejection reason, silence, sending without approval, and deciding the hire. She can read it at `small-business/skills/hiring-screener/reference/gotchas.md`.